**Q: I've heard that non-solicit and non-compete clauses get flagged as unenforceable when a vendor contract is under California law. Is that what the claude-for-legal skill says?**

It is. Anthropic's claude-for-legal vendor-agreement-review skill has a jurisdiction delta check, which compares a contract's governing law with places where enforceability departs from a team's playbook. That check lists non-solicits and non-competes as unenforceable in California, citing Bus. & Prof. Code §16600. It describes them as restricted in many EU jurisdictions and as enforceable with limitations elsewhere. The skill attaches the tag `[jurisdiction — verify]` to this item, so these statements are the skill's prompts for checking and need to be verified for the contract in question.